Yuki manages an organization in which each product team has its own workspace. A team lead asks her which federation rules relate to his workspace, and her hand-written notes record only rule names.

The rule objects returned by List Federation Rules contain workspace information. This Claude API endpoint, `GET /v1/organizations/federation_rules` in the beta organization API, shows three such fields in its example response: `applies_to_all_workspaces` is a boolean, `workspace_id` is a string, and `workspace_ids` is an array of strings. With the example's placeholder values, they look like this:

```json
{
  "applies_to_all_workspaces": true,
  "workspace_id": "workspace_id",
  "workspace_ids": [
    "string"
  ]
}
```

The query parameters offer no workspace filter, so Yuki fetches the rules and inspects these three fields herself. She signs in with `ant auth login --scope org:admin` first, because Admin API keys are not accepted.